Widget data in a custom Claude for iOS widget, meaning the counts, streaks, lists, and other things you enter, is saved on the device where you entered it. It doesn't sync to another device, and your device's backups don't include it. A widget can still send this data to a site you allowed, to a connected app, or to Claude. Custom widgets are made by Claude in a chat and are in beta on the Pro, Max, and Ultra plans.